Reordering the tool list between two Claude Messages API requests is enough to make `tools` differ, just as adding or removing a tool does. Prompt cache diagnostics report that case with a `cache_miss_reason` of type `tools_changed`. An edit to the `system` parameter is reported as `system_changed`. Switching the `model` produces `model_changed`, and so does switching only `speed`. In each case the comparison is against the request that `diagnostics.previous_message_id` references, and the reason appears in the response's `diagnostics` object.